Permissions in a construction project tracker are keyed on each agent's display name. A customer renames "Site reports" to "Daily logs," and the agent loses its access overnight.

A name is the wrong key. Claude Managed Agents identifies agents to an OAuth authorization server with a workload authorization grant, a short-lived JWT (in beta, available by request). Its `sub` claim is set by Anthropic and identifies the agent. The value is built from `tenant`, the ID at the end of the customer's issuer URL, and `agent_id`:

```json
{
  "sub": "wimse://identity.anthropic.com/issuers/iss_abcdefghijklmnopqrstuv/agent/agent_011CYm1BLqPXpQRk5khsSXrs"
}
```

The tracker should identify an agent by the combination of `iss` (the customer's issuer URL) and `sub`. The display name arrives in `nickname`, which the customer sets and which shouldn't be used for authorization.